**Further causes of prefix check failures**

The prefix check validates thinking blocks that a request sends back to a Claude Platform model with preserved thinking. Beyond direct edits to `system`, `tools`, or older turns, two more practices can cause it to fail. One is skipping thinking blocks whose text is empty, which should instead be returned exactly as the API sent them. The other is rebuilding a saved conversation. Each cause has a fix of its own.